Adding or revoking a certificate authority (CA) on a Claude Enterprise MCP tunnel is within reach of anyone who holds one particular tunnel token. A forward proxy that intercepts TLS can read that token under both inspection choices, because exempting the tunnel client from inspection still leaves the setup component's requests visible. The credential that grants this control over the tunnel's CAs is the setup token.